An interactive Claude Code session launched from within a non-saving parent session, for example a run started with `claude -p --no-session-persistence`, may not have its transcript saved either. Two steps handle this. The conversation on screen can be copied out with `/export`. The following session gets saved if you exit first and launch `claude` from your shell with the variable `CLAUDE_CODE_FORCE_SESSION_PERSISTENCE=1`. The notice that signals this situation starts with `Transcript saving is off — inherited CLAUDE_CODE_CHILD_SESSION marker`.